**Q: How are bulk fixes across many listings handled by the catalog-listings skill?**

This merchant agent skill in Anthropic's anthropics/commerce-agents repository has Claude begin small, showing the pattern on one or two listings first. The rest are staged only after the operator confirms that pattern. They go in batches that stay within the per-change item cap, the limit on items in a single change, and Claude is to say how many batches there are. Scope is limited as well: a bulk change contains the edits the operator asked for. Anything else that Claude notices on the way through is offered as a separate proposal.